Structured outputs on the Claude Developer Platform, launched for Claude Sonnet 4.5 and Claude Opus 4.1, can be used in two ways: with JSON or with tools. In the JSON mode, the developer provides the schema definition in the API request. In the tools mode, the developer defines the tool specifications, and Claude's output conforms to those tool definitions automatically.